Before Claude begins work on a Falcon Foundry task, the matching development skill needs to be loaded. That selection happens through a component that recognizes Foundry-related intent and loads the correct skill ahead of time. It is called the skill router, and it is part of the CrowdStrike Falcon Foundry plugin in the Claude marketplace.